# Troubleshooting: Claude Fable 5.1 misses detail in charts and dense images

**Symptom.** You send Claude Fable 5.1 a crowded chart or another complex image, and its answer overlooks details that are present in the picture.

**What to check.** Look at whether the model has any means of taking a closer look. On complex visual inputs, Claude Fable 5.1 performs best when it works iteratively: it analyzes the image, crops a part of it, and visually verifies what it sees. A request with the image and no tools leaves out the cropping step. The remedy is to supply tools that crop and zoom.

**Fix 1: an agent with a container.** This option gives the full benefit.

* Run the model as an agent, so that it can call tools over several steps.
* Give it access to a container that holds the raw images or videos.
* Install basic image-processing libraries in the container, such as PIL and OpenCV.

**Fix 2: a crop tool alone.** When operating a container is more overhead than you want, a single image-cropping tool still helps. You can begin from the working definition in the Claude cookbook's crop tool recipe:

https://platform.claude.com/cookbook/multimodal-crop-tool

**Confirming the change.** Rerun a chart question that previously came back incomplete. Read the transcript to see whether Claude Fable 5.1 cropped the relevant area, then compare the new answer against the values in the original image.